**Swapping the bearer header for `X-Api-Key` on each Python request**

Three steps return the Claude API key to the header that an unchanged proxy reads: confirm that `Authorization` holds the key, delete that header, and write `X-Api-Key`.

```python
import httpx2


def send_x_api_key(request: httpx2.Request) -> httpx2.Request:
    if request.headers.get("Authorization") == f"Bearer {api_key}":
        del request.headers["Authorization"]
        request.headers["X-Api-Key"] = api_key
    return request
```

In the `anthropic` package 2.0.0, register it as the HTTP client's `auth` function, which runs for first attempts and retries alike. `Anthropic` takes `http_client=DefaultHttpxClient(auth=send_x_api_key)`, and `AsyncAnthropic` takes `http_client=DefaultAsyncHttpxClient(auth=send_x_api_key)`.